When a shared Claude Code link lands in a browser and the branch, permission mode, and model it specified aren't applied, a missing Claude mobile app explains the result. Without the iOS or Android app, `https://claude.ai/code/new` falls back to the browser. There the link is read according to the prefill parameters for claude.ai/code, and `model`, `mode`, and `branch` are disregarded. Anyone relying on those three parameters needs the recipient to have the app installed.

```text
https://claude.ai/code/new?repo=acme/web-gateway&branch=main&mode=plan&model=claude-sonnet-5-5
```